**Do people who install my Claude Code plugin need to install its Node packages by hand? And can they switch off any automatic step?**

For a plugin copied into the cache, Claude Code installs the npm or Bun packages declared in the plugin's own `package.json`, so its hooks and MCP servers can load them. This happens each time a cached version directory is created: on install, on an update to a new version, and at session start when an enabled plugin isn't cached yet, as on a new machine.

The plugin's root directory must hold both a `package.json` and a supported lockfile (`bun.lock`, `npm-shrinkwrap.json` or `package-lock.json`), or nothing is installed.

Users can't opt out. No setting or environment variable disables the automatic install.